Estimating the bill after an Opus upgrade starts with the model being replaced. Token counts measured on Claude Opus 4.1, 4.5 or 4.6 may understate usage, because identical text can need more tokens on the new model even though each token is cheaper. Coming from Claude Opus 4.7, 4.8 or 5, the per-token cost drops as well. Coming from Claude Opus 5.5, prices stay the same. The target in all of these comparisons is Claude Opus 5.6 (`claude-opus-5-6`).